The Claude Academy course "Deploying Claude Enterprise with Confidence" organizes a Claude Enterprise rollout around five decisions. They are Structure & Identity, Access, Governance, Spend, and Visibility. The course presents these five as the configuration decisions that shape how Claude works for an organization and that determine whether Claude becomes infrastructure at the company.